`/plugin-audit` is a command included in RPG Maker Helper, the read-only Claude marketplace plugin by oasis-b for RPG Maker MV and MZ projects. Its subject is the RPG Maker plugins in a game: it checks their order, checks for conflicts, and sums up what each plugin does.

```
/plugin-audit
```